# Briefing: next-steps and the status of its repository

**What it is.** next-steps is a plugin in the GitHub repository anthropics/claude-plugins-community. After every turn it places up to three suggested next prompts above the input box.

**How it is built.** It belongs to the function-hooks kind of plugin, with its hooks in the file `hooks/register.tsx`. Three hooks do the work: `turn.complete` asks for suggestions, `ui.render` draws them, and `turn.start` hides them.

**What it leaves to the user.** The plugin's README is direct on this point: "The plugin never submits a prompt on its own." Choosing a suggestion only puts a draft in the prompt box, and the user sends it by pressing Enter.

**Where it appears.** Suggestions are drawn in the terminal alone. Other surfaces show nothing.

**Repository status.** The anthropics/claude-plugins-community repository is marked deprecated. Its README states that it "will be archived and then deleted" and sends people to claude.ai/plugins to find plugins instead. The same notice warns that plugins installed from this marketplace may stop loading and asks users to install them again from claude.ai/plugins.

**Background on the repository.** It describes itself as a read-only mirror of the community plugin marketplace for Claude Cowork and Claude Code. According to its README, every plugin listed in the marketplace was submitted through claude.ai, passed automated security scanning and was approved for distribution.